**A resumed conversation fails on every call**

When a saved Claude API session is rejected on each request for mismatched thinking blocks, the edit is part of the saved history itself. The session can be rescued by removing the invalid thinking or by setting the beta option `thinking.block_binding.prefix_mismatch_behavior` to `"drop_block"`. New thinking generated after the rescue passes the preserved-thinking check for as long as the history ahead of it stays fixed. Rescuing one session protects no others, so track down the edit to keep fresh sessions from breaking.